Thinking settings form part of the cached prompt in the Claude API, so changing them on Claude Opus 4.6 or Claude Sonnet 4.6 breaks the match with the prompt cache. The direction of the change makes no difference. Migrating from extended thinking (`thinking.type` `"enabled"` with a fixed `budget_tokens`) to adaptive thinking (`thinking.type` `"adaptive"` with `output_config.effort`) makes the first request afterward a cache miss. Rolling back from adaptive thinking to a budget, done between turns, makes the next request a cache miss too. Extended thinking is deprecated on both models.